# Glossary of Claude Tag API terms

**Claude Tag.** Claude acting as a teammate in Slack: a person mentions Claude in a channel, and Claude replies in the thread.

**Claude Tag API.** A beta interface, open only to Claude Enterprise organizations, whose requests carry the `experimental-claude-tag-2026-10-21` beta header. It does three main jobs. It changes Claude's behavior in a Slack channel or workspace, it audits which settings apply and where each one originates, and it gives Claude access to the organization's tools through Bundles.

**Level.** One of the three places where settings exist: the organization's Slack defaults in claude.ai, a workspace, or a channel.

**Setting.** A stored value such as `enabled`, `instructions`, `model` or `reply_mode`. Settings don't follow one shared rule. Each has its own values, limits and inheritance rule. A channel can turn Claude on while its workspace keeps Claude off, whereas a channel's instructions add to those of its workspace.

**Claude Tag Bundle.** A named set of access to tools, attached to a channel or a workspace. Bundles have rules and limits, and these decide whether the API accepts a change or refuses it.

**Credential endpoints.** The part of the API for a Bundle's service credentials. Credentials come in types and have limits.

**Domain endpoints.** The part of the API for a Bundle's allowed or blocked domains. Domains have match fields and limits.

**Restricted compliance configuration.** A configuration that narrows what an Enterprise organization may send to this API: only `GET` and `DELETE` requests.